The MCP Go SDK and MCP TypeScript SDK reference implementations of SEP-2468 (Model Context Protocol proposal, created 2026-03-25) handle the `iss` issuer parameter in the same way. Both record the expected issuer before the redirect to the authorization server, and both compare any `iss` they receive against that recorded value. A response that arrives without `iss` is rejected for the absence only when the server advertises support for the parameter through `authorization_response_iss_parameter_supported: true`.